# Decision Guide: Which Messages API Browser Action Fits the Job?

Four actions of the browser toolset in the Claude Messages API cover pointing, pressing keys, holding keys and running code. The questions below lead to each one.

**Should the cursor reach a spot without clicking it?**
That is the job of `hover`, whose input type is `BrowserHoverInput`. Its `target` is a `BrowserClickTarget`, so the destination may be a coordinate in the viewport or a reference to an element. An optional `tab_id` is accepted as well.

**Is a keyboard shortcut or a run of key presses needed?**
The `key` action, with input type `BrowserKeyInput`, presses a key or key chord. A chord joins modifiers to a key with "+", for example "ctrl+a" or "cmd+shift+p". Presses that follow one another are separated by spaces, as in "Backspace Backspace Delete". Supported common names include "Return", "Tab", "Escape" and "BackSpace".

**Must the key stay down for a while?**
Choose `hold_key` (`BrowserHoldKeyInput`). It keeps a key or chord pressed for a duration and then lets it go. No new notation is involved, because the key names and "+" chord syntax are those of `key`.

**Is the goal a value computed inside the page?**
For that there is `javascript_exec`, with input type `BrowserJavaScriptExecInput`. The JavaScript runs in the page context and can reach the DOM, `window` and page variables. What comes back is the value of the last expression, so the code is written as the expression to evaluate and must not use `return`.

| Need | Action |
|---|---|
| Move the cursor with no click | `hover` |
| Press a key, chord or sequence | `key` |
| Hold a key or chord, then release it | `hold_key` |
| Evaluate JavaScript in the page | `javascript_exec` |